Kwame's manager at a real estate firm is skeptical. If Claude missed the firm's style rules while writing a property listing, why would asking it a second time do any better? Kwame, who built the listing generator on the Claude API, has proposed adding a cleanup request after each draft.

His proposal is a chaining workflow, a sequence of focused requests in which each builds on the previous output. The second request is a different job from the first. While drafting, Claude has to balance creating the content with adhering to the constraints. In a separate revision step, the content already exists, so Claude can focus entirely on revising it. Kwame's follow-up request supplies the listing Claude just wrote and names the specific fixes to make, such as removing emojis and clichés.